Cell counting results written in the Allotrope Simple Model (ASM), a JSON-based standard for laboratory instrument data, use the key fields `total-cell-count`, `dead-cell-count`, `cell-diameter-distribution-datum`, `viability` (a percentage) and `viable-cell-density` (measured in cells/mL). The instrument-data-to-allotrope skill of Anthropic's bio-research plugin counts this among the frequently used techniques and points to the schema file `cell-counting/REC/2024/09/cell-counting.schema.json`.